**Exact command `review-pr` (claude-cookbooks) uses to submit the review?**

It uses `gh pr review` from the GitHub CLI. The `review-pr` slash command in anthropics/claude-cookbooks gives this form, to be run once the user has confirmed posting:

```
gh pr review $ARGUMENTS --body "YOUR_REVIEW_BODY" --approve|--request-changes|--comment
```

`$ARGUMENTS` is the PR number or URL, and `YOUR_REVIEW_BODY` is the placeholder for the review text. The three flags are alternatives, and the one used matches what the user chose: `--approve` goes with APPROVE, `--request-changes` goes with REQUEST_CHANGES, and `--comment` is for COMMENT only.